**Which prices produced this estimate?**

Rafael administers agents for a company that has a `modelPricing` table configured. He sees a cost estimate for a model and can't tell whether it was calculated from that table or from list prices.

The Python Agent SDK answers this with `costBasis`, a key in each `ModelUsage` entry of `ResultMessage.model_usage`. It names the price table that priced the model's latest request: `list` for list price, `managed` for a `modelPricing` table, or `unknown` when neither matched the model ID. The key requires Claude Code v2.1.246 or later. It isn't always present and isn't declared on the TypedDict, so Rafael reads it with `.get()` and flags entries that aren't `managed`.

```python
def not_managed(msg):  # msg is a ResultMessage
    return [
        (name, u.get("costBasis"))
        for name, u in (msg.model_usage or {}).items()
        if u.get("costBasis") != "managed"
    ]
```